Two retries is the most that Claude Code, Anthropic's agentic coding tool, gives a tool call it is unable to parse. If the call still can't be parsed after that, the turn finishes with an error. This limit arrived with release 2.1.307, whose changelog describes it as improved "recovery from unparseable tool calls."